**Go SDK for Claude: tried `New` and `Create` on `client.Files`, neither is right. What's the upload method?**

It is `Upload`. In the Anthropic Go SDK, you send a file to the Claude Files API with `client.Files.Upload`, and the params struct that goes with it is `anthropic.FileUploadParams`. Neither `New` nor `Create` is the name of this method.

```go
f, _ := os.Open("./upload_me.txt")
defer f.Close()

meta, err := client.Files.Upload(ctx, anthropic.FileUploadParams{
    File: anthropic.File(f, "upload_me.txt", "text/plain"),
})
```

The Files API is out of beta, and calling `client.Files` with no beta header needs Go SDK 1.65.0 or later, so check your version too.